# Email reply: "Can the catalog translation on the Claude API go faster?"

Hi Dana,

My answer depends on whether anyone is waiting for the result. You have two jobs, and they differ on that point.

The overnight refresh is read by nobody until the next week's release. A Claude API workload that nobody is waiting on isn't a latency problem, so I'd take it to Batch Processing and the `cost-optimize` workflow for cost optimization.

The launch-day job does have editors waiting. Each product description is an independent task, so we can run them concurrently, up to the point where rate limits become the bound. We could also pack several descriptions into one request. That can finish the job sooner, but it changes what the model reads, so we need the eval to confirm that quality held.

You asked about concurrency inside each task as well. It exists at two smaller levels. Independent read-only tool calls can run together, though that is not for near-instant tools like your glossary lookup, nor for tools with side effects or an order. Subagents can take independent subtasks side by side, but each one reads its own context, which can raise cost, and requests sent together don't share a cache.

One more thing from the last run: a handful of tasks sat far behind the rest. We should find out why before changing anything. If they were stalls, the levers are retry settings, rate-limit headroom (spare room under the limit), and compaction run off the user's path.

Best,
Ravi